**I've written the re-ranking functions from the Claude Cookbook RAG guide, but what database do I hand them when I want to run the Level 3 evaluation?**

Build a summary-indexed vector database first. Level 3 of the Claude Cookbook's "Retrieval augmented generation" guide (July 2024) combines summary indexing with re-ranking by Claude, and its evaluation starts with two lines of Python. The first creates an instance of the guide's `SummaryIndexedVectorDB` class under the name `"anthropic_docs_v3"`. The second loads the summary-indexed documents from a JSON file.

```python
level_three_db = SummaryIndexedVectorDB("anthropic_docs_v3")
level_three_db.load_data("data/anthropic_summary_indexed_docs.json")
```

The resulting `level_three_db` is what the guide passes to its retrieval evaluation. The summaries matter at this level because the re-ranker shows Claude each candidate document's summary when asking it to choose the most relevant ones.